Halfway through setting up Google access for Claude Desktop, a web developer named Sofia stops. In her web projects she always registers a callback address where Google sends users after sign-in, and she is hunting for the one Claude Desktop expects. She has even messaged colleagues asking which address to paste.

There is nothing to paste. Claude Desktop on third-party inference connects to Google's remote MCP servers, such as BigQuery, with an OAuth client of the **Desktop app** type. Desktop-app clients accept loopback redirects, meaning redirects back to the user's own machine, automatically. No redirect URIs are added.

Sofia selects **Desktop app** as the application type under **APIs & Services → Credentials → Create credentials → OAuth client ID**, copies the **Client ID** and **Client secret**, and moves on to the entry in the Enterprise Admin Console.